While auditing stored credentials, an engineer at a wine importer notices that a supplier portal's password contains `%25`. The order-checking agents run on self-hosted Claude Managed Agents with the egress gateway, and the engineer's instinct is to change the password that afternoon, days ahead of the planned upgrade.

The value does need replacing. In deployments that use the egress gateway, sandbox code could read `environment_variable` credentials whose value contains `%25` or ends in `%2`, and an exposed secret remains valid until it is replaced.

The timing should be reversed, though. Look for affected credentials, upgrade every egress gateway, and replace the values after that, so that the replacements aren't exposed too. If the importer runs three gateways and has upgraded two, the new password waits for the third. The documentation in the new release's archive lists further checks after a leak.